Twenty million users across Europe handle their spending, saving, budgeting and investing in one app, according to a customer story that Anthropic published about the company behind it. The service was built for individuals and businesses whose lives are international. That company is bunq, which Ali Niknam founded in 2012 and which ranks as Europe's second-largest neobank, or app-based bank.